**Questions and answers: steering work to the right Claude model**

**Which model did Anthropic suggest for which work?**
Its cost guide of August 4, 2026 assigned Haiku to high-volume and routine tasks, Sonnet to everyday work and analysis, Opus to long-horizon work and coding, and Fable to the hardest problems.

**Must an organization choose one?**
No. The guide said many organizations use several, often on the same project. In its hypothetical insurance example, Haiku tags and triages documents while a frontier model helps an adjuster evaluate a complex commercial claim.

**Who holds the cost controls?**
That depends on how Claude is run. When it is a product for employees, the admin holds them. When it is an API behind applications, the engineers who build on it do. Anthropic says most large customers use both.

**How does a Claude Enterprise admin steer model use?**
Model controls have two levels. Entitlements determine which models a team can access, while defaults set the model on which a new conversation starts. An admin could default most staff to Sonnet and entitle the teams with the hardest work to the most capable models.

**How can an engineer on the Claude Platform combine models?**
Under the advisor strategy, a smaller model like Sonnet handles most of a task and calls a frontier model at key moments, for instance to evaluate work before it ships. With the advisor tool, that consultation happens only when the smaller model hits a wall, so the larger model is paid for only where its judgment is applied.

**Can reasoning be adjusted call by call?**
Yes. The effort parameter sets how much reasoning the model does on a given call. Anthropic suggests lower effort for routing and extraction and higher effort for the final recommendation, which confines peak rates to the calls that need them.